Which recent Claude launches are ready to turn on, and which admin settings accompany them, was one of the questions that Anthropic said a webinar on December 17, 2026 would answer. Attendees were also to hear about changes in three areas (Claude apps, enterprise controls and the Claude Platform) and to learn where setup guides for every covered item can be found. Anthropic named this session "Claude Rearview Roadmap Review: December 2026".